**I spotted a folder called csharp-lsp while browsing Anthropic's claude-plugins-official repo on GitHub. What does it actually do?**

csharp-lsp is a C# language server plugin for Claude Code. Its README describes it as a "C# language server for Claude Code, providing code intelligence and diagnostics." The language server itself is a program named csharp-ls, which you install with either the .NET tool command or, on macOS, Homebrew.

The plugin sits in the `/plugins` folder of the claude-plugins-official repository. That folder holds internal plugins developed and maintained by Anthropic, so csharp-lsp is one of Anthropic's own rather than a third-party entry from `/external_plugins`.